**Q: My understanding is that a hypothesis test is for checking whether a difference I see could just be luck. Does Anthropic's Data Analyst plugin treat it that way?**

Yes. According to the plugin's statistical-analysis skill, hypothesis testing is used when you need to determine whether an observed difference is likely real or could be due to random chance. The skill names three common scenarios. One is A/B test results, where the question is whether variant B is actually better than A. Another is a before/after comparison, asking whether a product change actually moved the metric. The third is a segment comparison, such as whether enterprise customers really have higher retention.